Aiko teaches an evening programming course and records screencasts in VS Code. Her Claude Code chat panel needs to match the design shown in her earlier videos, and she keeps three project windows open while recording.

The design is controlled by the **New Look** setting of the Claude Code VS Code extension. With extension version 2.1.333 or later, she switches it like this:

1. Search VS Code's settings for `claudeCode.newLook` and select the **User** tab.
2. Check the box to turn New Look on, or uncheck it to turn it off. Before v2.1.335, the setting is a dropdown, where she selects **On** (`true`) or **Off** (`false`).
3. Open the Command Palette and run **Developer: Reload Window**.

Aiko repeats the reload in each of her three open windows. The chat panel and the sessions list then show the design she chose.